To make review pleasant, the developer of a Claude-powered helpdesk for a web-hosting company writes a quick HTML page and drops each support ticket's text into it with string formatting. The support lead will open the page to approve the tickets as test cases.

The shortcut is unsafe. Eval inputs, the cases an app is run and graded on, are untrusted text when they come from transcripts, tickets and logs, because outsiders wrote them. Interpolating them into hand-written HTML is how a `<script>` in a support ticket ends up running in the reviewer's browser.

The `/claude-api build-eval` workflow therefore rules out ad-hoc HTML pages for this content. The developer has two options: present the tickets in a markdown file with each one in a fenced block, or use the workflow's report builder, which escapes, sanitizes and sandboxes case text when producing `report.html`.